**Q: A colleague told me that in the Ship Your First Managed Agent workshop you don't write the code yourself. Is that true?**

Yes, your colleague is right. Claude Code writes all of it, and there is nothing to type by hand. In each part of this Anthropic workshop you paste one prompt into Claude Code and then talk to the agent you just built. Part 1, allotted 10 minutes, uses:

```
get the agent online
```

Part 2 (multiagent, 15 minutes) uses:

```
give it a team of investigators
```

Part 3 (memory stores, 12 minutes) uses:

```
give it memory
```

For Part 1, the workshop says you can put the prompt in your own words if you like.